**Workflow connectivity inside Claude Code and AI chat tools**

Claude Code and third-party AI chat tools that teams have adopted were the examples Stephen O'Brien gave of "more remote places" where his company might offer its connectivity power. He raised the idea while pointing to MCP, the Model Context Protocol, as a trend of the moment. O'Brien leads Product at Tines, and in Anthropic's case study he said Tines was looking at how it might do this.